**Five routes for Scribe batch jobs**

Five routes cover batch work in a proxy server for Zoom Scribe. Two act on the job collection: `POST /batch/jobs` and `GET /batch/jobs`. Three address one job by its ID: `GET /batch/jobs/:jobId`, `GET /batch/jobs/:jobId/files` and `DELETE /batch/jobs/:jobId`. The partner-built Zoom plugin in anthropics/knowledge-work-plugins calls these the batch helper routes and lists them in its Scribe samples validation as a useful detail from Zoom's scribe-quickstart sample.